Anthropic's commerce agent guide is one of five production guides to common use cases on Claude Platform. It covers building two kinds of agents, shopping agents and merchant agents, starting from an open-source blueprint. That blueprint runs on all three paths for building with Claude: the Messages API, the Claude Agent SDK, and Claude Managed Agents.